Enterprise-Managed Authorization, an extension to the Model Context Protocol (MCP), establishes a delegated authorization flow. The enterprise identity provider (IdP) acts as an intermediary between the MCP client and the MCP server. The client asks the IdP for a special type of token, the Identity Assertion JWT Authorization Grant, abbreviated ID-JAG. It then exchanges the ID-JAG for an access token from the MCP server's Authorization Server.